A consultant wants Claude Code to help draft replies from her Gmail inbox. She added an MCP (Model Context Protocol) server entry of her own pointing at `gmail.mcp.claude.com` and tried to sign in. The sign-in stopped with this:

```text
"gmail" is Anthropic-hosted and doesn't support local OAuth. Connect it via Settings → Connectors on claude.ai (requires `claude auth login`), then it'll be available here automatically.
```

Claude Code shows this in the `/mcp` panel or from `claude mcp login` when the server's URL points at an Anthropic-hosted connector host that authenticates through a third-party identity provider. Such hosts include `microsoft365.mcp.claude.com`, `gmail.mcp.claude.com`, and `gcal.mcp.claude.com`. Signing in locally won't work for them. She removes her entry with `claude mcp remove gmail` and connects Gmail at claude.ai/customize/connectors with the account she uses in Claude Code. The connector then appears automatically if her active authentication is a claude.ai subscription login.